A site reliability engineer supports an agent in which Claude writes scripts that call internal tools. When a run misbehaves, her logs do not say where the script ran or how long that environment lasts.

Programmatic Tool Calling (PTC) on the Claude API runs Claude's code in a code execution container, which has an ID beginning with `container_` and an expiration timestamp. Both values can be logged. The PTC agent in the Claude Cookbook example published November 24, 2025, written in Python and using `claude-sonnet-4-6`, printed them after a response:

```
[Container] ID: container_011CVSAwq5J4vNPi3A4P2Rwh
[Container] Expires at: 2025-11-24 05:41:33.430636+00:00
```

The first line identifies the container and the second gives the moment it expires, with a `+00:00` offset. Recording the same two values after a response gives the engineer the container's identity and its expiry time.